An engineer is writing a warehouse stock calculator in a language with no official Claude SDK. She wants Claude to reason through the arithmetic in depth, and she has to hand-build the HTTP call. The request goes to the Messages API at `https://api.anthropic.com/v1/messages` with three headers: `Content-Type`, `x-api-key` and `anthropic-version: 2026-10-21`. Nesting is the part to get right. The `display` setting, here `"summarized"`, sits inside `thinking` next to `"type": "adaptive"`. The `effort` setting, which controls thinking depth on Claude Opus 5.6, belongs in a separate top-level object, `output_config`.

```bash
curl https://api.anthropic.com/v1/messages \
  -H "Content-Type: application/json" \
  -H "x-api-key: $ANTHROPIC_API_KEY" \
  -H "anthropic-version: 2026-10-21" \
  -d '{
    "model": "claude-opus-5-6",
    "max_tokens": 16000,
    "thinking": {"type": "adaptive", "display": "summarized"},
    "output_config": {"effort": "high"},
    "messages": [{"role": "user", "content": "What is 27 * 453?"}]
  }'
```